**Shut it down first, sort out certificates afterward? Removing one install of a Claude Enterprise MCP tunnel.**

Reverse that. An install is one cluster's or host's copy of the tunnel stack, and three checks come before you stop it:

1. Record the certificate authority (CA) fingerprints of every install.
2. Move the CA, only if a first Docker Compose host is leaving while added hosts that use its certificate stay.
3. Test a remaining install.

The teardown then runs in this order:

4. Stop the departing install.
5. Revoke its tokens.
6. Revoke its CA, provided nothing else uses it.
7. Delete its credentials.

The fingerprints from step 1 tell you which CAs to leave alone in step 6, where revoking a CA that is still in use makes requests fail immediately.